**Change board question: what's the rollback story for each EFS setup step?**

It differs by step, which is why Enterprise Frontier Safeguards (EFS, in beta on Claude Platform) should be planned before anyone starts.

- **Getting access for an organization:** you can't roll this back yourself. Removing access means contacting your Anthropic account team.
- **Attaching a customer-managed key:** no rollback exists. The attachment is permanent.
- **Using customer-owned storage (your own bucket):** this is partly reversible. You can switch to a different bucket or stop using yours, but stopping takes the workspace off EFS.

For a change record, list access as reversible only through Anthropic, the key as irreversible, and storage as changeable with the loss of EFS on that workspace if the bucket is dropped.